**I assumed Enterprise Frontier Safeguards for customers only worked on the direct Claude API. We reach Claude through a cloud provider, so are we out?**

Not necessarily, because the Claude API is just one of five platforms. Enterprise Frontier Safeguards (EFS) keeps a customer's safety data in a bucket that you or the customer holds, and offering it to customers is in beta on each of these:

- Claude API
- Amazon Bedrock (bedrock-runtime)
- Claude Platform on AWS
- Claude Models on Google Cloud (Anthropic managed)
- Claude Models on Google Cloud (Google managed)

Two of them, Amazon Bedrock and the Google-managed option, have setup steps of their own. On those same two, EFS is not currently available to a company that has a Business Associate Agreement with Anthropic.